`output_config.format` is the canonical API-level parameter for JSON outputs in the Claude Messages API. JSON outputs are the part of structured outputs that controls the format of Claude's response. A similarly named parameter, `output_format`, exists as a convenience: some SDK methods, such as `.parse()`, accept it, but it is not the canonical form.